**How long does Claude's Research take, and can I check what it tells me?**

Expect a thorough answer in minutes. Research is the feature in the Claude apps where Claude runs a series of searches that build on one another before it responds, and the answer comes with easy-to-check citations. Those citations are how you verify the findings: if you ask Claude to research options for a team offsite, for example, you can check the citations behind what it reports. You need a paid plan (Pro, Max, Team, or Enterprise) and web search turned on, and you can use it on the web, in Claude Desktop, or in Claude Mobile.